**Four merchant portals, one set of checks**

Every vertical example in Claude for commerce, the open-source blueprint for shopping and merchant agents, includes a merchant portal over fictional data. Reading them from the operator's seat shows how proposed changes differ by industry.

A *travel* operator looks at an occupancy calendar and moves rates for a window of dates. The matching storefront sells date-bound inventory and presents an itinerary component.

An *entertainment* operator tracks event pacing and releases holds in a way that adds real capacity. Customers on the other side work with timed holds, waitlists, transfers, and a venue map.

A *telecom* operator reviews plan mix, and each price move states the lines affected. Subscribers see account context and a plan matrix.

A *retail* operator gets the daily digest, staged restocks, staged listing fixes, and the analysis delegate running over a SQL view. Shoppers use search, comparison, plans, cart, checkout, and memory on the built-in components.

Whatever the industry, the merchant agent stages a write first and it is applied later, after a person approves it outside the conversation. Guardrails are the limits on those writes, and examples include maximum price move, promotion depth, restock size, campaign budget, and protected fields.

Consider a retail restock. Its size is tested against the guardrails when the agent stages it. Clearing that test does not settle the matter, because the guardrails are evaluated again when the restock is applied. A price change meets the maximum price move check at the same two moments.